An IT administrator at a retailer has put spending ceilings in place for Claude, yet several groups reach them well before month end, and her only move so far has been to shift the ceilings. On Claude Enterprise, spend caps set the ceilings, while other levers decide how fast groups approach them. There are four to examine. The first is the model default and effort level, which most usage runs on. The second is organization instructions, guidance that reaches members inside the conversation and steers softly without enforcing a limit. The third is customizations such as skills and Projects, which let members reuse prompts and context. The fourth is members' agentic usage habits, since a task left running keeps drawing from the organization-wide pool. These levers move spend before any cap is reached.